Tool Runner is a helper in Anthropic's SDK that runs the tool loop for a developer. For computer use, where Claude operates a desktop through screenshots, clicks and typing, the developer passes an instance of their computer toolset subclass in `tools`, along with the prompt. Tool Runner keeps the loop going until Claude replies without a tool call. The computer toolset is a beta class in the Python and TypeScript SDKs and needs Python SDK version 1.12.0 or later.